`ANTHROPIC_AUTH_TOKEN`, like `ANTHROPIC_API_KEY`, takes priority over profiles once it is exported. Anthropic's beta Terraform provider uses the exported value on the Claude API ahead of every profile, whether a login or a federation profile, and prints no warning about the choice. The one condition that changes this is a `profile` argument in the `provider "anthropic"` block: when the block sets it, the exported key or token no longer wins.